**Pushed a plugin change to a feature branch in GitLab, Sync automatically is on, and nothing updated in our claude.ai org. Is the webhook broken?**

That result is expected and doesn't point to a faulty webhook. For a GitLab-hosted plugin marketplace, the project that holds your organization's plugins, organization sync on claude.ai reads the default branch. With **Sync automatically** on, a push to that default branch is the only kind that starts a sync, so your feature-branch push was ignored.

Get the change onto the default branch and the sync will start. This applies to gitlab.com and self-managed instances alike, both of which connect through a GitLab configuration, currently in public beta.